Copying code out of an editor, pasting it into Claude.ai, and carrying the answer back is the routine when the assistant cannot touch the project directly. The Anthropic product that removes this shuttling is Claude Code. Because it reaches the whole codebase, the files, and the terminal directly, unlike Claude.ai, it carries out the task in place rather than leaving the transfer of code to you.